A developer at a travel agency is designing a service for an AI application and has three things on the whiteboard: a flight search, the customer's calendar data, and a ready-made vacation planning routine. He can't work out who should set each one in motion.

The Model Context Protocol (MCP) settles that. An MCP server offers its functionality through three building blocks, and a different party controls each:

- **Tools** are functions that the server runs, and the model controls them.
- **Resources** are read-only data sources for context, and the application controls them.
- **Prompts** are pre-built instruction templates, and the user controls them.

So the flight search becomes a tool that the model calls, the calendar data becomes a resource that the application handles, and "Plan a vacation" becomes a prompt in the user's hands.